The token file that spiffe-helper writes in an Idira Secure Workload Access (SWA) setup holds the JWT-SVID, the short-lived token that gets exchanged for an Anthropic access token. Any process able to read this file can call the Claude API as your workload. Make the file readable only by the workload itself.